The time-series line chart pattern in the data-visualization skill, from the Data Analyst plugin in Anthropic's anthropics/knowledge-work-plugins repository, draws one line for each category in a DataFrame `df`. It loops over `df.groupby('category')`, plots every group with `linewidth=2`, puts a framed legend at upper left, and formats the x-axis dates with `fig.autofmt_xdate()`.

```python
fig, ax = plt.subplots(figsize=(10, 6))

for label, group in df.groupby('category'):
    ax.plot(group['date'], group['value'], label=label, linewidth=2)

ax.legend(loc='upper left', frameon=True)

# Format dates on x-axis
fig.autofmt_xdate()
```